If a rate limit group still fails to show up after you ask a Claude workspace's listing for inherited values, lack of an override is no longer the explanation. Either the organization has set no limit for that group, or the group doesn't apply to this workspace, as with a model group whose models the workspace can't access at all. This narrower meaning of absence holds for Rate Limits API workspace list calls made with the query parameter `include_inherited=true`.